# Style guide: wording the `content` of an error result for Claude

A client tool on the Claude API is one that your own code runs after Claude asks for it in a `tool_use` block. Your reply is a `tool_result` block, and its `is_error` field is set to `true` in two situations: the tool broke while running, or Claude's call was invalid. The rules below cover the text that travels with that flag.

**Rule 1. Pass along the real failure.** If a weather lookup throws a network error, place the error message in `content`:

```json
{
  "type": "tool_result",
  "tool_use_id": "toolu_01A09q90qw90lq917835lq9",
  "content": "ConnectionError: the weather service API is not available (HTTP 500)",
  "is_error": true
}
```

With that text, Claude can call the tool again, or it can tell the user that the weather service is unavailable and suggest trying later.

**Rule 2. Say what to try next.** State the problem and the step Claude should take. `"Rate limit exceeded. Retry after 60 seconds."` does both.

**Rule 3. Avoid generic wording.** A message such as `"failed"` leaves out the context Claude needs to recover or adapt, so it has to guess.

**Rule 4. Name what was wrong with an invalid call.** When a required parameter is absent, identify it in a user message like this one:

```json
{
  "role": "user",
  "content": [
    {
      "type": "tool_result",
      "tool_use_id": "toolu_01A09q90qw90lq917835lq9",
      "content": "Error: Missing required 'location' parameter",
      "is_error": true
    }
  ]
}
```

Claude can then send the call again with the missing information supplied. In every case, `tool_use_id` holds the `id` of the `tool_use` block being answered.